Picture an export job reading the transcript of a very large session that ran on a user's machine, which the Compliance API calls a local session (a remote session runs in the cloud). The job's parameters are all valid, yet the local session messages endpoint answers 400 and says that one transcript page is too large to read. The job should not repeat the identical request. It can recognize this case by the code `transcript_page_read_limit_exceeded`, found in `error.details.error_code`.